Embedding dimensions are the axes along which a large language model such as Claude scores each token, and they carry no labels. A single dimension may capture a meaning for which there is no good human word. The model invents or discovers the dimensions during training, and decoding what they mean is one focus of interpretability research.